**Questions and answers: actions and lookups in the Upwork plugin for Claude**

*Does the Upwork plugin for Claude only read information?*
Its tool names suggest otherwise. Several are named for actions, among them `upwork__invite_freelancer`, `upwork__end_contract`, `upwork__boost_profile`, `upwork__confirm_draft` and `upwork__confirm_attachment_upload`.

*Do the action tools have related lookup tools?*
Several share a subject with a tool that begins with `get` or `list`. Drafts appear in both `upwork__get_draft` and `upwork__confirm_draft`. Uploads appear in `upwork__get_upload_status` and `upwork__confirm_attachment_upload`. Profiles appear in `upwork__get_profile` and `upwork__boost_profile`, and invitations appear in `upwork__list_client_invitations` and `upwork__invite_freelancer`. These pairings come from the names, since the plugin's marketplace listing shows the tools by name without describing how they work together.

*Which other lookups are included?*
For accounts, the plugin has `upwork__get_account` and `upwork__list_accounts`, and for agencies it has `upwork__get_agency`. It also includes `upwork__get_job_posting`, `upwork__get_messages` and `upwork__get_rate_insights`. A tool named `upwork__get_tool_help` is in the list as well.

*With a tool named for ending a contract, do contracts move into Claude?*
According to the listing, they do not. It states that hiring, contracts and payments stay on Upwork.

*What part of the work does Claude take on?*
The listing assigns Claude two jobs, drafting and matching. Its full sentence is: "Claude handles the drafting and matching, while hiring, contracts, and payments stay on Upwork."